To pull Claude's written reply out of a Claude API response in the Anthropic Python SDK, select the block by its type and not by its position. A response from `claude-sonnet-5-5` may put a thinking block first, in which case index 0 is not the text. The Claude Cookbook handles this with a `next(...)` expression that checks `block.type == "text"`.

```python
import anthropic

CLIENT = anthropic.Anthropic()
response = CLIENT.messages.create(
    max_tokens=8000,
    messages=[{"role": "user", "content": "Write a customer support question."}],
    model="claude-sonnet-5-5",
)
text = next(block.text for block in response.content if block.type == "text")
```